Reviewing a genealogy site's code one chunk after another takes too long, so its developer is sketching a queue of parallel workers with a supervisor on top. Claude Managed Agents offers this as multiagent orchestration, in which an orchestrator agent hands work to subagents.

Anthropic's internal defect-search benchmark shows one concrete setup over a corpus cut into 201 parts. It used the `multiagent_20261001` type, with inline agents and dynamic workflows both turned off. The orchestrator (Claude Fable 5.2, Claude Fable 5.1, or Claude Opus 5.5) ran at `high` effort. A single predefined agent served as the subagent and was called once for each part, with at most 25 calls running at a time.

Subagents stayed at their model's default effort, which is `high` for Claude Sonnet 5.5 and `medium` for Claude Haiku 5.5.